**Q: Which plans get the Claude sidebar in Docs, Sheets, and Slides? I assumed it was Enterprise only.**

It isn't limited to Enterprise. Claude for Google Workspace, the extension that puts a Claude sidebar in Google Docs, Sheets, and Slides, is available in beta on five plans: Pro, Max, Ultra, Team, and Enterprise. A qualifying Claude plan is only one of two requirements, though. You also need a Google account that is allowed to install apps from the Google Workspace Marketplace. If your organization blocks those apps, a Workspace admin has to allow or install Claude before you can use it, whichever of the five plans you have.